**Claude Desktop's minimum Windows version**

Claude Desktop changed its minimum Windows version in v3.1623.0 (2026-10-20) to Windows 10 version 2004, which is build 19041. PCs that run an older Windows keep the version of Claude they already have. The Microsoft Store version of the app was unchanged by this release's new minimum.